**Q: How do I stop my 5-minute prompt cache from expiring between turns on the Claude API?**

Send a keep-alive request: a request on the same, unchanged prompt prefix with `max_tokens: 0`. Send one every 4 minutes, and count those minutes from the start of the previous request. Re-reading the prefix refreshes the cache entry.

Anthropic measured this method on a 20-issue triage job with Claude Fable 5.1. In the reported August 26, 2026 test cells (each a combination of cache setting and pause schedule), every keep-alive request that got an answer refreshed the cache, and its response reported no output tokens. An earlier round on August 23 had used `max_tokens: 1` for the keep-alive requests.